`custom_id=f"classify-{i}"` embeds an input's list position, supplied by `enumerate()`, in the identifier of a Claude Message Batch request. Because each result carries that identifier, Python code can trace an output to the text it came from. Storing each answer under `results[result.custom_id]` and looping over `sorted(results.items())` prints every ID beside its answer.

```python
# each Request was created with custom_id=f"classify-{i}"
results = {}
for result in client.messages.batches.results(batch.id):
    if result.result.type == "succeeded":
        msg = result.result.message
        results[result.custom_id] = next((b.text for b in msg.content if b.type == "text"), "")

for custom_id, classification in sorted(results.items()):
    print(f"{custom_id}: {classification}")
```